An ordinary `tool_result` block is also the vehicle for errors when Claude's code has called one of your tools through programmatic tool calling on the Claude API (code execution tool `code_execution_20260120` or later). The error text goes in `content`, and `tool_use_id` identifies the call that failed:

```json
{
  "type": "tool_result",
  "tool_use_id": "toolu_abc123",
  "content": "Error: Query timeout - table lock exceeded 30 seconds"
}
```

The script running in the container receives this text and can handle the failure appropriately.